An Access Transparency event can pass verification while some of its served fields remain unproven. `workspace_uuid` is one such field: it is served on events, but the proofs from Claude Platform's beta transparency log do not extend to it. The same gap applies to any newly introduced field until it becomes part of the serialized log entry. What decides coverage is whether the field is included in a leaf version.